**Can a teammate spin up its own sub-team? I'm picturing a hierarchy with a few mid-level managers.**

No. Agent teams in Claude Code, an experimental feature, can't be nested. A teammate cannot spawn teammates of its own, and only the lead, the main session that assigns tasks and synthesizes results, can manage the team. The structure is one lead with its teammates, and there is no middle layer. If part of the work needs more hands, ask the lead to spawn the extra teammates, since team management belongs to it alone.